**I like jotting down observations about my colleagues through the year. If I do that via Windmill HR in Claude, those notes stay visible only to me, right?**

That's right. The Windmill HR connector for Claude supports private notes, which are running notes about colleagues that only you, as their author, can see. The listing describes them as "ready when review season arrives," so the purpose is to build up observations over time and have them on hand when you write performance reviews. They are a separate feature from 1:1 agendas, which are shared.